**Looking for the unabridged reasoning**

An engineer maintains an internal tool that grades how well Claude solves logistics puzzles. He wants every step of the model's reasoning in its original form, so he tries one setting after another, hoping that one of them unlocks the full text.

The setting he is changing is `display`, part of the thinking feature on the Claude API. Thinking is the work that Claude does before it answers. No `display` value returns the raw thinking. When a thinking block shows text, that text is a summary written by a different model from Claude's full thinking.

Trying more values will therefore not help. In the rare case that a project needs raw thinking, the route is to contact Anthropic sales at sales@anthropic.com. Otherwise, the engineer can work from the summaries, which keep the key ideas.